Eric Veiel holds three titles at T. Rowe Price: President, Co-head of Global Investments, and Chief Investment Officer. In the September 10, 2026 announcement of the firm's Claude expansion, he described Claude as an extension of a research process that has served the firm's clients for nearly 90 years. He said: "Claude lets our investment professionals cover more ground and go deeper on what matters."